Zoom's SDKs add significant size to mobile apps, so a developer embedding the Meeting SDK or Video SDK on iOS or Android may want to limit the effect on download size. Zoom-recommended techniques for doing so, taken from Zoom's developer forum and blog, are collected in a guide that calls for the `zoom-meeting-sdk` and `zoom-video-sdk` skills. That guide is titled SDK Size Optimization, and it ships with the Zoom plugin at `partner-built/zoom-plugin` in the `anthropics/knowledge-work-plugins` repository on GitHub.